# The StockPilot weekly-report skill

StockPilot is the example system in Workshop W5 of Code with Claude 2026. It is an inventory-management agent for an outdoor-gear retailer, it runs on simulated inventory data, and participants decompose it using Skills, code execution and one subagent. Anthropic publishes the materials in the GitHub repository anthropics/cwc-workshops and marks them as not maintained and not accepting contributions.

One piece of that decomposition is a skill, a file of instructions to be loaded for a particular kind of task. The skill for the inventory report lives at `agent-decomposition/.claude/skills/weekly-report/SKILL.md`, and its frontmatter states what it covers and when to load it:

```markdown
---
name: weekly-report
description: Structure and data sources for the weekly inventory report. Load this when the task is "weekly report", "Monday report", or "summarize inventory status".
---
```

The body opens with an instruction about method. Claude is told to produce the report by writing one Python script, run through code execution, that reads the CSV files and emits markdown. Tool calls made separately for each SKU (each product identifier in the inventory) are ruled out in one sentence: "Do not make per-SKU tool calls."

The skill gives the size of the data as its reason. It describes the CSVs as large and puts the stock_levels file at about 67k rows. Its closing instruction is therefore a single script that loads the files once, computes everything and prints the markdown. It also names the alternative that it rejects: "Don't page through the data with tool calls — that's exactly the pattern this skill replaces."